**Ours is an internal tool. If signing in with Claude never asks for an organization, can I still keep outsiders from logging in?**

Yes, through the app's **Who can link** setting, which can limit sign-in to members of your organization. That works even though the approval page shows no organization choice. In signing in with Claude (beta), an authorization request needs no organization when two conditions hold: it has only sign-in scopes (`openid`, `email`, `profile`, `offline_access`), and it has no `connection_type`. In that case the person isn't asked to select one. Every other request, Linked billing requests for example, needs one of the person's Claude organizations.